Priyanka hosts a recipe database for her catering company and exposes it to AI apps at `https://example.com:8443/mcp`. The address is public and answers correctly, but Claude can't connect to it.

The port number in the address is the cause. A custom connector, which links Claude to a remote MCP (Model Context Protocol) server, requires that server to be reachable on the standard HTTPS port, 443. Claude can't connect to a URL that specifies any other port, and 8443 is another port. Priyanka needs to serve her MCP server on port 443 and then give Claude a URL that doesn't name a different port, in the form `https://example.com/mcp`. The server must also stay reachable over the public internet from Anthropic's IP ranges, unless an MCP tunnel is in use.